Thirty lines of JavaScript would be enough to score a Claude-powered ski-resort snow-report writer today, and its developer is tempted to write them from scratch.

In a project with no runner, the Claude API skill's `runner-scaffold.mjs` is the better start because it is already shaped for hillclimbing, meaning repeated comparison of new variants against a baseline. Adding a `v2` variant later takes one flag instead of a refactor. The scaffold already includes:

- rep-aware filenames plus resume
- frozen-pairwise-reference handling
- read-only `_state.json`
- jittered backoff
- a per-case wall-clock ceiling
- a served-model assertion
- a harness-integrity gate
- a failure sidecar

She copies it into the repository and fills in `loadCases`, `runCase` and `gradeCase`. The gate makes the first run exit 2 until she personally passes `--approve-harness`.